`/review-contract`, a skill in Anthropic's legal plugin, lists four common problems in intellectual property (IP) clauses. A broad IP assignment could capture the customer's pre-existing IP. Work-for-hire provisions may extend beyond the deliverables. Unrestricted feedback clauses may grant perpetual, irrevocable licenses. And the license scope may be broader than the business relationship needs. Claude is meant to look for these while analyzing a contract against the organization's negotiation playbook.